The beta headers for fallback credit form two families with two dates each:

| Family | `2026-07-01` version | `2026-06-01` version |
| --- | --- | --- |
| `fallback-credit-` | `fallback-credit-2026-07-01` | `fallback-credit-2026-06-01` |
| `server-side-fallback-` | `server-side-fallback-2026-07-01` | `server-side-fallback-2026-06-01` |

They are alternatives, so one header that is valid for the platform is enough to enable this Messages API beta, which discounts the retry of a refused request on another model. The `server-side-fallback-` family isn't listed for Amazon Bedrock, Amazon Bedrock (bedrock-runtime) or Claude Models on Google Cloud (Google managed).